At a logistics company, Claude is switched off in the organization's Slack defaults. An administrator's report nevertheless lists the dispatch channel as on, although neither that channel nor its workspace stores a value.

The cause can be an Enterprise Grid rule in the Claude Tag API, a beta for Claude Enterprise organizations only. One Slack channel can be set up under a second workspace of its Enterprise Grid. When the channel and its own workspace both leave `enabled` unset, a `true` stored for the channel under that other workspace wins over the Slack defaults.

Only `enabled`, the setting that controls whether Claude is on, crosses workspaces like this. The model, instructions and other settings do not. To confirm the cause, the administrator reads the channel with `include_inherited` set to `true` and checks whether the source of `enabled` has the type `slack_grid_channel`.